**Why the claude-for-manufacturing plugin has an intake form**

The claude-for-manufacturing plugin, in the GitHub repository anthropics/claude-plugins-official, defines handoff contracts. Each one fixes the shape of the data that one skill emits and another consumes. The intake form is one of them. At contract version 7, it is emitted by the `customer-inquiry-intake` skill and consumed by the `quote-build` skill, and it belongs to chain 1, which runs from RFQ (request for quotation) to quote.

The form exists because RFQs follow no standard format. One customer sends a PDF drawing package with "can you do this?" in the email body. Another sends a spreadsheet of 40 line items and no drawings. A request can also be a portal export with its fields in an unfamiliar order, a phone photo of a marked-up print, or a forwarded thread whose real requirement sits in the fourth message down. All of these collapse into the one consistent shape of the intake form.

The contract names two properties as mattering most. The first is that every field records its origin, meaning which file and which page, so an estimator can verify a value without re-reading the package. An inquiry-level `field_sources` object does this for all header and commercial-term fields, and each line item carries its own `field_sources` scoped to that line.

The second property is that missing information and ambiguous information go into separate registers. A field the customer never stated calls for a question to the customer. A field stated contradictorily in two places calls for a decision. Merging the two lists would hide which response each problem needs.